**Worked example: completing a flight destination in the Model Context Protocol (MCP)**

An MCP resource template is a parameterized URI, such as `travel://flights/{origin}/{destination}`. A user filling it in may not know that the travel server works with airport codes. If the server declares the `completions` capability, it can suggest values for each parameter through the `completion/complete` method, so the user finds valid values without knowing the exact format. Typing "JF" for `origin`, for instance, might bring back "JFK".

Suppose the user has accepted `JFK` and now types "Bar" for `destination`. Under protocol version 2026-07-28, the client sends this request:

```json
{
  "jsonrpc": "2.0",
  "id": 3,
  "method": "completion/complete",
  "params": {
    "ref": {
      "type": "ref/resource",
      "uri": "travel://flights/{origin}/{destination}"
    },
    "argument": { "name": "destination", "value": "Bar" },
    "context": { "arguments": { "origin": "JFK" } },
    "_meta": {
      "io.modelcontextprotocol/protocolVersion": "2026-07-28",
      "io.modelcontextprotocol/clientInfo": {
        "name": "example-client",
        "version": "1.0.0"
      },
      "io.modelcontextprotocol/clientCapabilities": { "elicitation": {} }
    }
  }
}
```

Three parts describe the situation. `ref` identifies the template and has the type `ref/resource`. `argument` names the parameter being typed and holds the partial text. `context.arguments` carries the origin that is already settled, which clients should include for multi-parameter templates so the server can narrow its suggestions.

The travel server replies:

```json
{
  "jsonrpc": "2.0",
  "id": 3,
  "result": {
    "resultType": "complete",
    "completion": {
      "values": ["BCN", "BGI"],
      "total": 2,
      "hasMore": false
    },
    "_meta": {
      "io.modelcontextprotocol/serverInfo": {
        "name": "travel-server",
        "version": "1.0.0"
      }
    }
  }
}
```

Inside the `completion` object, `values` is the array of suggestions, and `total` and `hasMore` sit beside it. `BCN` is Barcelona and `BGI` is Barbados. Both match "Bar", and both have flights from JFK.